Before a sprint plan can be drafted, five questions need answers. Who is on the team, and how available is each person this sprint? How many days or weeks does the sprint run? What is prioritized in the backlog, which may be pulled from a tracker, pasted in or described? Did anything go unfinished last sprint? Is anything blocked on other teams? These are the inputs requested by the `/sprint-planning` skill in Anthropic's product-management plugin, published in anthropics/knowledge-work-plugins.